When a teacher asks for extra room to work on the worksheet, only the worksheet should change, and a request for another column in the observation grid should alter only the document holding that grid. Requests like these differ from edits to shared content, such as the exit ticket, which every document that pulls the content follows. The rule confining a one-document change to its target is in Step 5d of Anthropic's `k12-lesson-plan-creation` skill.